**Two exposures compared: agent infrastructure and agent autonomy**

Anthropic's guide "Zero Trust for AI agents" says that the AI-driven speed-up in exploitation "matters twice" for any organization that deploys agents. The two exposures differ in where the risk sits.

**The infrastructure.** Agents run on infrastructure, and the guide says that this infrastructure is exposed to AI-accelerated offense like the rest of the organization's estate. The concern is a present one in Anthropic's view, since models are already able to find serious vulnerabilities that human reviewers and traditional tooling overlooked for years.

**The agents themselves.** The second exposure is particular to agents. They introduce autonomy: they interpret goals, select tools, and execute multi-step operations. The guide warns that traditional access controls won't prevent agents from misusing legitimate permissions, that is, permissions they were properly granted. It adds that monitoring needs to account for attacks designed to succeed through persistence rather than exploitation.

**What separates them.** In the first case the weak point is a bug in a system. In the second, an agent can do harm with access that it legitimately holds.

**Who is best placed.** The guide describes the best-positioned organizations with two traits, which line up with the two exposures. Their fundamentals are strong enough that AI-assisted scanning finds fewer bugs in the first place, and their agent deployments were architected for breach from day one. Anthropic notes that these organizations will not necessarily be the ones with the most advanced AI.